**When a launch issue has no match in the calibration table**

"This doesn't match any pattern in the calibration — needs a human call." That is the statement Claude is told to make when a launch review turns up an issue that the company's calibration table, its record of what blocks and what is only FYI, does not list. Issues of this kind are called novel, and the gap is stated openly so that a person decides. The rule belongs to the severity calibration step of launch-review, a skill in the product-legal plugin of Anthropic's claude-for-legal repository.